Encrypting an Anthropic Workspace's stored data with a customer-managed encryption key (CMEK) depends on two things: the organization must have CMEK enabled, and a key configuration must exist, made through the External Keys API. The Workspace then refers to that configuration by its ID. In the Anthropic Terraform provider, the ID appears as `external_key_id`, one of the read-only attributes of each entry in the `items` list of the `anthropic_beta_workspaces` data source.